Someone in the European Union who uses Anthropic's services and needs to raise a support inquiry can do so by chat. The place to start is a page in the Claude Help Center, at support.claude.com, whose chat tool accepts inquiries from EU users. That page is called "Designated Point of Contact for Users in the EU".